**Pulling the counterpart and the text out of inter-agent traffic**

A parser for messages between agents in Claude Managed Agents (beta) needs the message body and the identity of the other thread. The body is `content` in both directions. If the thread being streamed wrote the message, the recipient is given by `to_session_thread_id` and `to_agent_name`, and the event is `agent.thread_message_sent`. If the message came in from another thread, the author is given by `from_session_thread_id` and `from_agent_name`, and the event is `agent.thread_message_received`. The parser should pick the `to_` or `from_` pair according to the event type.